**Choosing an update approach for a Claude Desktop fleet**

How much control an IT team wants over release timing determines which update option suits a third-party (3P) deployment of Claude Desktop. A team that wants fixes delivered without doing anything itself should keep auto-update enabled, which is the recommended setup. When the goal is simply for releases to land on devices later, a slower release channel fits. A team that wants to push every version through its own MDM (mobile device management) system, on its own timetable, disables auto-update and takes over distribution.